Self-hosted Claude Managed Agents is available by request, and the request goes to your Anthropic account team. There is a second route for people whose organization has already been granted access: a member of such a Claude Console organization signs in to the Claude Console at https://platform.claude.com and switches to that organization.